The JWT library in a bowling alley chain's login service asks for an allow list of algorithms and a set of keys. The developer is about to let lane-booking agents in and doesn't know what to enter in either field.

The agents belong to a self-hosted Claude Managed Agents deployment, which signs workload authorization grants (JWTs traded for access tokens). The OAuth authorization server accepts four signing algorithms for a grant:

```
RS256, ES256, ES384, ES512
```

The keys come from the deployment's operator. The developer asks for two things together: the deployment's issuer URL and the key set at its `jwks_uri`, and then trusts both for grants. On each request, the server verifies the signature under the key set it trusts for the grant's `iss` claim. A fetched key set may be kept for 5 minutes at most, and a pasted one is replaced at once with each whole new set.